**I already use `Anthropic()` in my Python app. To call Claude through Foundry, do I keep that client and just swap in my Foundry key?**

Swapping the key is only part of it, because the class changes too. In the Anthropic Python SDK, Foundry has its own client class, `AnthropicFoundry`, which you use instead of `Anthropic`. Import it from the same `anthropic` package and construct it with your key and the name of your Foundry resource:

```python
from anthropic import AnthropicFoundry

client = AnthropicFoundry(
    api_key="...",
    resource="my-resource",
)
```

Once it is built, you send requests with `client.messages.create(...)`, passing a model such as `claude-sonnet-5-6`, a `max_tokens` value and a `messages` list.